A platform lead wants the tool calls of her company's managed-agents sessions to run on machines that her team operates, and she has to decide how much of the plumbing to write.

The Anthropic TypeScript SDK offers three beta building blocks for serving managed-agents sessions from a self-hosted environment:

- `client.beta.environments.work.worker({ ... })` is the full worker. It polls for work, sets up each session, runs the tools and keeps the work item alive.
- `client.beta.environments.work.poller(...)` is the poller, which only claims work items and yields them.
- `client.beta.sessions.events.toolRunner(...)` is the session tool runner, which runs the tool for each call a session is waiting on and posts the result.

The worker fits if she wants the whole job handled. To observe each tool call or manage the work lifecycle herself, she drives the poller and session tool runner directly instead. The session tool runner sends no heartbeats for the work item.